Seeing who belongs to your Claude organization from a terminal has two prerequisites: the latest release of the `ant` CLI, and a shell where you have signed in with the `org:admin` scope. Those same conditions apply to the CLI's other organization commands for the Admin API. One area is handled differently, since organization webhooks need another way of signing in than the standard admin sign-in. For the member list, the command is `ant organization:users list`.

```bash
ant organization:users list
```